To read Braze content blocks through Claude, a marketer has `get_content_blocks` and `get_content_block_info`; to read email templates, there are `get_email_templates` and `get_email_template_info`. Each pair follows the same naming pattern, with a plural name and a singular name ending in `_info`. The four tools are listed with the Braze connector in the Claude marketplace.